`managed-mcp.json` gives Claude Code a fixed set of MCP servers and exclusive control over them. The file sits in a system path, one of `/Library/Application Support/ClaudeCode/`, `/etc/claude-code/`, or `C:\Program Files\ClaudeCode\`. Administrators place it there with MDM, GPO, fleet management, or any other process running with administrator privileges. Server-managed settings cannot deliver it.